Missing the first events of an agent's reply can come down to ordering. If an application sends its `user.message` before it is listening, the session may emit events in the interval, and those events never appear on a stream opened later. The cause is a property of the Claude Managed Agents session event stream (beta): its real-time updates cover only events emitted after it opens. Opening it before sending anything avoids this race condition.